**Decision guide: who manages storage under EFS ZDR**

A company that offers zero data retention with Anthropic's Enterprise Frontier Safeguards (EFS ZDR) in a product built on Claude chooses who holds the storage and who responds to Safety Cases, which are the flagged risks that automated safety monitoring creates for review. Under EFS, the company or its customer brings the storage for inputs and outputs, and neither Anthropic nor the cloud provider keeps a copy once the data is delivered there.

**Option 1: "Your customer manages."** This option fits when the customer should have more control and can accept more setup.
- The customer stores safety data in its own cloud account, and its team reviews the cases.
- The company's team can see only the Safety Cases, which don't include the customer's inputs and outputs.
- The customer is the party that has EFS ZDR.

**Option 2: "You manage."** This option fits when less setup for each customer is the priority.
- The company's team stores safety data and reviews cases on its customers' behalf.
- That team can access the flagged inputs and outputs.
- The company is the party that has EFS ZDR.

**What stays the same.** Whichever party becomes the storage owner configures access policies and audit logging, and it encrypts safety data with its own keys. Under either option the owner can use Amazon S3 or Google Cloud Storage in its own account. The owner's cloud provider bills as usual for storage, reads, writes, key operations, and any network transfer.